A content lead at an international retailer has one writer and hundreds of product blurbs, emails and posts to keep in the same voice across many markets. She doubts that a single person can oversee that much material.

A figure in Anthropic's case study on brand.ai speaks to her doubt. The case study says brand.ai's platform, which is powered by Claude, enabled one copywriter to manage 600 pieces of content. It also reports that the platform maintains brand consistency across thousands of global touchpoints, the channels and experiences through which people encounter a brand. The approach is to turn static guidelines into a dynamic system and to automate routine brand management tasks, which the case study says frees creative teams for strategic work. The 600 figure is a result reported for brand.ai's platform, and the case study does not state the period it covers.